**Forecasts and their assumptions in an initiation report**

Anthropic's anthropics/financial-services GitHub repository contains an equity-research plugin, and that plugin's initiating-coverage skill ships a template for an equity research initiation report. The template calls for forward projections covering 3-5 years. Its projected financial model has one column per estimated year, 2025E, 2026E, 2027E, 2028E and 2029E. The rows come in four pairs, each a figure in millions of dollars followed by a ratio: revenue with growth %, gross profit with margin %, EBITDA (earnings before interest, taxes, depreciation and amortization) with margin %, and free cash flow (FCF) with FCF margin %.

Four kinds of key assumptions follow the table. They concern revenue growth drivers, margin progression, capital expenditure (CapEx) as a percentage of revenue, and working capital. Three charts accompany them: a revenue bridge showing the growth drivers, a margin waterfall showing the path to profitability or margin expansion, and a free cash flow trajectory.

When the company is private, the template adds a part titled Fundraising & Valuation. A history table records the round, date, amount, valuation and lead investors for Seed, Series A, Series B and later rounds. A valuation evolution chart shows the progression over time, and three current metrics close the part: the latest valuation, the implied valuation multiple and a comparison to public peers.

A second, separate list of assumptions appears later, under DCF (discounted cash flow) Analysis. It also has four entries: revenue growth stated as a compound annual growth rate (CAGR) over 2025-2029, the terminal growth rate, the weighted average cost of capital (WACC), and the EBITDA margin in the terminal year. The 2025-2029 window covers the same five years as the columns of the projected model.